**Q: I copied one `thinking` setting to every Claude model we call, and a few requests now fail. Isn't it the same everywhere?**

No. Thinking, where Claude reasons before it answers, is configured through the `thinking` field of a Claude API request, and each model handles that field's values in its own way. On some models, thinking stays off until you set `thinking`. A model with only extended thinking, which is deprecated, rejects adaptive thinking with a 400 error: `adaptive thinking is not supported on this model`. For that error, move to a model with adaptive thinking, or use extended thinking until you do. To learn which values a particular model accepts, read `capabilities.thinking.types` from the Models API.